Some parts of a skill can send the model off on time-consuming work that produces nothing useful. To spot this, Claude is told to go through the test-run transcripts as well as the final outputs. Where a transcript suggests that the skill is causing the waste, one option is to cut the parts behind it and observe the result. More generally, anything not pulling its weight should be removed. In Anthropic's skill-creator skill, from the claude-plugins-official repository, this principle is named "Keep the prompt lean."